**Could I leave the wait tool out of `tools` entirely and define it later with `tool_addition`, once I need it?**

That won't work. In the Claude Messages API, a `tool_addition` block can't define the wait tool that async tools use. The block can only reference, by name, the wait tool's entry in `tools`:

```json
{
  "type": "tool_addition",
  "tool": { "type": "tool_reference", "name": "wait" }
}
```

The `tool_reference` points to an existing entry, so keep that entry in `tools`. This block is how you bring the wait tool back after a `tool_removal` block withdrew it. Defining a custom tool called `wait` in a `tool_addition` block is no substitute either, because that custom tool replaces the wait tool.